To tell a server that it handles both in-band form requests and out-of-band URL requests, an MCP client includes both modes in its capabilities at initialization:

```json
{"capabilities": {"elicitation": {"form": {}, "url": {}}}}
```

Supporting both is not required, but supporting neither is disallowed: at least one of `form` or `url` MUST be supported. The object being declared is the `elicitation` capability, and declaring it is a MUST for any client that supports elicitation under Model Context Protocol proposal SEP-1036. That proposal was created on 2025-07-22 and is preserved as a Final record without later protocol changes.